Entering the API key again in the in-app configuration window, then restarting the app, is the fix in Claude Desktop on third-party (3P) when an encrypted saved key loses its secure storage. It's needed after the application-data directory is copied or restored to another device or another OS user account without that storage, for example by a setup script, disk image, or profile template. It's also needed when a Windows profile is rebuilt, roams without the user's DPAPI keys (DPAPI is the secure storage used on Windows), or belongs to a local account whose password an administrator reset.